Good, warn and critical are the three status levels that mark each flag in a monthly close. Reconciled items get good. Missing receipts and uncategorized items get warn. Duplicates and settlement gaps that remain unresolved get critical. These pills appear on a page that also has stat tiles for revenue, gross margin percent and net income with their month-over-month change, a table of reconciliation results, and separate panels for the P&L narrative and the checklist of open items. The page is the visual artifact defined by month-end-prep, a skill in Anthropic's Small Business plugin.